A technology reporter is drafting a story on how much software AI companies still write by hand. She needs attributable figures and wants to know what the human engineers do now.

Anthropic Deputy CISO Jason Clinton gave numbers in his July 21, 2026 article on securing Anthropic's software development lifecycle. At that time, he wrote, Claude authored about 80% of the code merged into Anthropic's codebase, having evolved "from coding assistant to primary creator and reviewer."

A second figure measures something different: who does the merging. More than half of all code was being merged by Anthropic's internal version of its Claude Tag product. Human engineers, according to Clinton, focused on directing, setting intent and owning final approval. The reporter should keep authorship (about 80%) separate from merging (more than half) and date both to July 2026.